`bundle_on_call`, `bundle_attachment_not_supported`, `cmek_operation_unsupported` and `cmek_not_ruled_out` are the four Bundle error codes of the Claude Tag API, a beta for Claude Enterprise organizations only. All four have status `400` and come from a request to change a Bundle's instructions, repositories, plugins, credentials or domain entries. The first two concern the Bundle itself: it belongs to the organization's on-call setup, or it has an attachment that the API can't edit. The other two concern customer-managed encryption keys (CMEK). The code appears in `error.details.error_code`.